One file in Kwame's codebase handles logins, profiles, and settings together, and everyone dreads opening it. He already knows how it should be divided but can't spare the afternoon.

Refactoring with a clear scope, such as extracting code, splitting large files, or organizing module structure, works well in a Claude Code cloud session. That is a Claude Code session running on cloud infrastructure with code from a GitHub repository. Kwame sets the boundaries in his prompt:

```
The UserService class in /src/services/user.go is 800 lines long.
Split it into three focused services:
  - UserAuthService (login/logout/sessions)
  - UserProfileService (profile CRUD operations)
  - UserPreferencesService (settings/preferences)

Ensure all tests still pass.
```

Because the structure is defined up front, Claude is unlikely to need guidance mid-task. The test suite lets Claude verify that the refactor didn't break existing functionality. The work takes time, so Kwame starts it and reviews the organized result later.